After one successful run, the setup component of an MCP tunnel stack in Claude Enterprise makes no further API call on Argo CD, provided that the certificates were obtained with a setup token. As a result, you don't need the token available for the second sync or any sync after it. What later syncs require depends on who creates the certificates, and this is the setup token case.